A developer advocate read a thoughtful post from an engineer in an online community and wants to message her on LinkedIn without sounding like a sales bot. The compose-outreach skill in the Common Room plugin structures a LinkedIn message in three steps. It starts with a personal acknowledgment of what the sender noticed about the recipient. One brief sentence then says why the sender reached out. It ends with a soft invitation to connect or respond. The skill's formats guide gives this example:

> Saw your post about [topic] in [community] — our team has been thinking about the same problem. Would love to share what we've learned. Open to a quick chat?

He can fill in the topic and the community from her post and keep the result within the guide's 300-character maximum.